The MCP contributor ladder in SEP-2148 (created 2026-01-15) defines six roles for the Model Context Protocol project. Five of them are Contributor, Member, Maintainer, Core Maintainer and Lead Maintainer, ranging from anyone who contributes to the ultimate project authority. The sixth, Community Moderator, is a parallel track concerned with code of conduct enforcement and community health. Each role comes with a summary, key privileges and a minimum timeline.